Basic retrieval of webpages and PDFs is what Claude's web fetch tool provides when a Microsoft Foundry deployment is hosted on Azure. No dynamic filtering trims the content with code, no cache bypass is offered, and response inclusion cannot be used. Every model can still fetch, by way of the Messages API. The limit comes from the tool version, because `web_fetch_20250910` is the only one that Azure-hosted deployments support.